Ask your AWS organization's policy owners for one change early, since the edit is often in their hands and not yours. The change matters if a resource control policy (RCP) blocks AWS STS actions for principals outside the organization; with no such RCP, you skip it. Without it, the Claude Console's **Test setup** reports several failed checks and fails at the IAM roles. What you are asking for is an exception for Anthropic's AWS account, used by customer-owned storage on Amazon S3 in the Enterprise Frontier Safeguards beta.